Every spend limit in the Claude Enterprise Spend Limits API has a `period`, the recurring window over which the limit is enforced and spend resets. The sole supported value is `monthly`, under which spend resets at 00:00 UTC on the first of each calendar month. Client code should nonetheless handle `period` as an open set. Paired with the scope, it identifies the limit: a spend limit is keyed by `(scope, period)`.